When a tool call's outcome alone doesn't explain what happened in a Claude Managed Agents session, its inputs and results may. The terminal view of `ant beta:sessions connect`, in version 1.32.0 or later of the `ant` CLI, groups those with status events and token usage as detail that can be switched on or off. Press Ctrl+O to switch it while connected. To have it visible as soon as you attach, add `--verbose` (or `-v`):

```bash
ant beta:sessions connect sesn_011CZkZAtmR3yMPDzynEDxu7 --verbose
```